**How to extract a photographed bill under the ap-processor skill**

These steps follow the intake and extraction reference of the ap-processor skill in Anthropic's Small Business plugin.

**1. Decide whether the document is text or an image.** An uploaded PDF normally extracts as clean text. A scanned PDF is an image and gets the same treatment as a phone photo. Photos of paper bills suffer from glare, cropping and skew, so expect low-confidence fields as the usual result.

**2. Pull every field.** The list is the vendor name as printed plus the matched vendor record in the ledger, invoice number, invoice date, due date (or terms if only terms are printed), subtotal, tax, freight or delivery, total, PO number, and line items with description, quantity, unit price and extended amount. Remit-to details are captured when they differ from the vendor on file. The rule for gaps reads: "Empty is a valid value; invented is not."

**3. Run the footing check.** A bill foots when its lines plus tax plus freight equal its total. If they do not, report the mismatch and give both figures. The skill says this usually means a line was cropped out of a photo, which is where a plausible-looking guess does the most damage.

**4. Tag each field's confidence.**
- High: machine-readable text, or a number that foots against the lines.
- Medium: read from an image but internally consistent.
- Low: glare, cropping, handwriting, or a total that does not foot.

**5. Hold the doubtful amounts.** Surface low-confidence money fields by vendor and invoice number, and keep them out of any payment run until the owner confirms them.